Once Terraform has created an agent and an environment, their IDs are what a Claude Managed Agents session needs. Both are available as `id` on the resources of the beta Anthropic Terraform provider, as `anthropic_beta_environment.sandbox.id` and `anthropic_beta_agent.assistant.id` when the blocks carry those labels. To expose them from the configuration, add outputs named `environment_id` and `agent_id`:

```hcl
output "environment_id" {
  value = anthropic_beta_environment.sandbox.id
}

output "agent_id" {
  value = anthropic_beta_agent.assistant.id
}
```